# Questions and answers: which side does the work on Claude Platform?

Several Claude Platform features divide work between the Claude API and your own systems. These answers say where the line falls.

**When a request is refused, who retries it on another model?**
Either side can. Safety classifiers on some models can decline a request. With server-side fallback, the API retries on a fallback model during the same call and hands back one response. With client-side fallback, a middleware in the Anthropic SDKs retries on the fallback models you have listed.

**Whose browser does the browser use tool operate?**
Yours. The tool lets Claude navigate webpages, read them and interact with them in your own browser environment.

**How does the computer use tool differ?**
Its target is a desktop environment, where Claude takes screenshots and controls the mouse and keyboard.

**Is there SDK help for wiring these up?**
The Python and TypeScript SDKs contain the browser and computer use SDK toolsets. They are classes that connect the browser use tool or the computer use tool to a browser or desktop. Supplying that browser or desktop is your part.

**Must I open an inbound port for Claude to reach an MCP server in my private network?**
No. MCP tunnels connect Claude to such servers over an outbound-only connection, and no inbound ports are open.

**Who produces OpenTelemetry spans?**
It depends on the kind of tracing. In SDK tracing the Anthropic SDK emits them in your application, and in API tracing the Claude API sends them to your observability platform.